The Qt5 library step is the second stage of the build in the Zoom Video SDK Linux session-join example, found in the partner-built Zoom plugin of Anthropic's knowledge-work-plugins repository. Run from the extracted `zoom-video-sdk-linux_x86_64` directory, it copies everything under `samples/qt_libs/Qt/lib/` into `lib/`. A shell loop then gives each `libQt5*.so.5` file a symlink whose name drops the trailing `.5`, before the script returns to the parent directory.

```bash
cp -r samples/qt_libs/Qt/lib/* lib/
cd lib
for lib in libQt5*.so.5; do
    ln -sf $lib ${lib%.5}
done
cd ..
```